A DevOps lead wrote hooks in his company's Claude Code settings. He worries that a plugin an employee installs could alter what those hooks receive or overturn what they decide.

Where the sec-default mod is seated, that does not happen. Settings hooks of this kind are classic hooks, and their events match `classic.*`. From its outermost seat, sec-default continues each of these events past the user tier, the part of the chain that holds the plugins a person installs. In code, continuing past that tier is:

```ts
next.to(e, "append")
```

The result for the DevOps lead is twofold. The organization's settings hooks see the engine's own input, and the answer they give stands. Classic hooks are among the things that a person's plugin could never reach before function hooks, and sec-default keeps them that way.